# Questions and answers: rejected requests from MCP servers in Claude Code

**A tool call failed with `needs additional permissions`. What happened?**

The MCP server answered with a 403 `insufficient_scope`, meaning it wants an OAuth scope (a named permission), and the message names that scope. The server now appears in `/mcp` as needing authentication.

**I authenticated again and the scope is still missing. Why?**

Check for `oauth.scopes` in the server's config. When it's set, Claude Code requests that list at authentication. Add the missing scope to it, restart Claude Code, and then authenticate again from `/mcp`.

**My server uses a `headersHelper`. Do I have to act on every 401 or 403?**

No. A `headersHelper` is a command that generates headers when Claude Code connects. After a tool call returns `401 Unauthorized` or `403 Forbidden`, Claude Code re-runs the command, provided the trust rule for project and local-scope servers permits it. It then reconnects with the fresh headers and makes one retry. The needs-authentication status appears in `/mcp` only when that retry fails as well.

**My OAuth server sits behind a gateway that requires a header. Which requests carry it?**

Signing in through such a gateway requires Claude Code v2.1.299 or later. Sign-in, token refresh, and token revocation requests to the server's origin carry the configured headers, with `Authorization` excluded. The origin is the scheme, host, and port in the server's `url`.

**The header is configured, so why does the gateway still block me?**

The authorization page opens in your browser, which doesn't send the headers configured in Claude Code. Sign-in also fails at an authorization server on a different origin when a gateway in front of it requires the header. In either case, ask whoever runs that gateway to let those requests pass without the header.